Compressing a request body does not let it slip under the Claude Messages API's request size limit, because the body is also measured after decoding. If a compressed body sent to `POST /v1/messages` expands beyond the limit, the API rejects it with status 413. The response names the condition `request_body_too_large_after_decoding` in its `error.details.error_code` field.